An engineering manager prefers systems with fewer moving parts. Going through the customer-support breakout in Anthropic's agent-sdk-workshop repository, where participants build a tier-1 support agent, he wonders whether a separate helper for composing customer messages earns its place or whether the main agent could write them alone.

The breakout suggests testing this directly. That helper is the `writer` sub-agent, and one of the component experiments is to remove it so that the main agent drafts replies itself. The question to answer is whether reply quality drops, and it is posed as an open one. He can run the same request with and without `writer`, for instance the test prompt "Draft a reply to T-1049 that's friendly but takes under 10 seconds to read." Putting the two drafts side by side gives him his evidence.